To keep test traffic apart, a developer of a Go warehouse-robot dashboard selects saved credentials called "staging" in code. For months a wrapper script has unset the shell's key before launch, since otherwise the Claude calls went out with that key.

That script answered a Go SDK v1 behavior: `ANTHROPIC_API_KEY` and `ANTHROPIC_AUTH_TOKEN` won over `option.WithConfig`, `option.WithProfile` and `option.WithFederationTokenProvider`.

The Go SDK v2, on API version `2026-10-21`, uses a single credential option passed to `anthropic.NewClient` as it is. No other credential is read from the environment or from a profile on disk:

```go
client := anthropic.NewClient(option.WithProfile("staging"))
```

The wrapper can be deleted. Code that relied on an environment variable overriding one of those three options must change, because the option now wins. Passing a second credential option makes every request fail.